**I've run a knowledge base for years. What does the /kb-article skill say about spotting missing articles and dealing with ones that do nothing?**

The last two of the knowledge base (KB) writing best practices in the /kb-article skill cover this. The skill is part of the customer-support plugin in Anthropic's knowledge-work-plugins repository.

First, track what's missing. The skill counts every ticket that could have been a KB article as a content gap. Second, measure impact. Articles that don't get traffic or don't reduce tickets need to be improved or retired. Either shortfall is enough to call for action, and in the skill's article lifecycle, a retired article is one removed from the knowledge base.